Compaction (beta) can summarize older turns of a Messages API conversation while keeping the most recent turns word for word, and it can build the summary in the background while an agent keeps working. It replaces client-side compaction, likely the most common reason integrations need to change for preserved thinking, the check that Claude's encrypted thinking blocks return with their original context on affected models and accounts, including all accounts on Claude Fable 5.2 and Claude Mythos 5.2. Availability on Amazon Bedrock, Google Cloud Vertex AI, and Microsoft Foundry should be checked before use.